Every round of a dependency upgrade in a drone-mapping company's monorepo works the same way: the lead agent starts a batch of new helpers, each one reads its package from scratch, and nothing moves until the last helper reports back. The helpers are then discarded. One large package stalls each round, and the bill reflects all the rereading.

On Claude Fable 5 the better arrangement is long-lived subagents, helper agents that hold on to their context from one subtask to the next. They save time and cost through cache reads, and they avoid bottlenecking on the slowest subagent.

In practice, the developer assigns each package a subagent that persists across rounds and communicates asynchronously with the orchestrator, the lead agent, instead of making it block on returns. A cache read's price differs by model, so the size of the saving depends on the model in use.